A medical director at a Medicaid managed care plan is asked by his team what actually happens between receiving a provider's paperwork and seeing a suggested outcome on screen.

In the prior-auth-review-skill from Anthropic's anthropics/healthcare repository, that stretch is Subskill 1, Intake & Assessment. Claude reads and follows `references/01-intake-assessment.md` and works through six steps. It collects the prior authorization request information, validates provider credentials and codes, and searches coverage policies. It then extracts clinical data, assesses medical necessity against the policy criteria, and generates a recommendation of APPROVE, DENY or PEND.

The director can also tell his team that the skill's README calls these draft recommendations, which appropriate professionals must review and confirm. The README adds that in default mode the AI recommends only APPROVE or PEND, with the logic configurable in `rubric.md`.